**`is_error: true` in a Claude API tool result**

`is_error` is a flag on the `tool_result` block, the content block that an application uses to return a tool's outcome to Claude. Setting it to `true` marks the call as failed. When a tool raises an error inside a tool-use loop, the application should put the error message in the block's `content`, set the flag, and send the block back instead of crashing. Typical triggers include a calendar API that rejects an event with too many attendees and a malformed date. In Python, for a `tool_use` block named `block`:

```python
{
    "type": "tool_result",
    "tool_use_id": block.id,
    "content": "Too many attendees (max 10)",
    "is_error": True,
}
```